Twenty results by default, at least 1 and at most 100, starting after zero skipped items unless the caller asks otherwise: these are the paging numbers that the mcp-builder skill in anthropics/skills shows for a Python MCP tool that lists resources. Pydantic validates the bounds through the `Field` constraints `ge` and `le`. The page size is set by `limit` and the count of skipped results by `offset`, and the skill's Python MCP server guide puts both in an input model named `ListInput`.

```python
limit: Optional[int] = Field(default=20, description="Maximum results to return", ge=1, le=100)
offset: Optional[int] = Field(default=0, description="Number of results to skip for pagination", ge=0)
```